The standard flow of an Inference hooks file check (beta, Claude Enterprise) is the one where an AI security server's verdict decides whether a covered claude.ai upload goes ahead. It applies under four conditions:

* **Check files** is on.
* **Enforce verdicts** is on.
* Shadow mode is not in effect.
* The upload is inside the rollout percentage.

The **Limit by role** setting applies to file checks as well.